**Organization** is the **Scope** value to choose in the Claude Console when a Developer API key has to work in several workspaces. **Scope** is the setting for the workspace a key works in. Selecting **Organization** adds a requirement: every Claude API request made with that key must name a workspace in the `anthropic-workspace-id` header.